Sam's statistics study group meets on Thursdays. During a chat on claude.ai, Claude built him a small simulation with sliders for sample size, and he wants the others to try it. The picture that he pasted into his notes with "Copy as image" is only a snapshot, and nothing in it moves.

The simulation is an inline visual, drawn by Claude in the flow of the conversation as a lighter version of Artifacts. To reopen the interactive version later, or to share it, Sam asks Claude to turn the visual into an artifact. A message in the same chat such as "Turn this visual into an artifact" makes the request. What served as a whiteboard during the conversation becomes a document.

Inline visuals are available on the web and in the Claude desktop apps, on all plans while in beta, and not on mobile yet.